The permissions file for a grant-writing assistant keeps growing. Each time the developer adopts another piece of Claude Managed Agents, first sessions, then memory stores, then webhooks, another hand-written statement lands beside the ones for ordinary model calls.

Claude Platform on AWS has a managed IAM policy for this combination: `AnthropicLimitedAccess`. It is the one to attach when a principal (the IAM identity making requests) must run inference and also use every Managed Agents action. It grants all `AnthropicInferenceAccess` actions, plus the Managed Agents actions for agents, sessions, environments, vaults, memory stores, webhooks and self-hosted environment work.

Three details matter before swapping it in. The policy applies to `Resource: "*"`. It includes the `Get*` and `List*` wildcards, which read content in every workspace. It allows `AssumeConsole`, the action for opening the Claude Console, only under a condition.